**Q: I work in university administration, not teaching or research. Is it correct that Anthropic intends Claude for staff like me too?**

That's correct. Anthropic addresses administrators as their own group when it describes Claude for higher education, its university-wide plan. It says Claude helps administrative teams with work such as drafting policy and onboarding communications, reviewing transcripts, and building budgets. One of Anthropic's sample prompts asks for a budget narrative, addressed to the provost's office, explaining the need for three new positions in a data science department. Anthropic also says institutions can deploy Claude across departments with the security and compliance controls they need.